How many more calls can be sent before the Claude API starts rate limiting? That count comes back in the `anthropic-ratelimit-requests-remaining` response header. The ceiling it counts against, the maximum number of requests within any rate limit period, is in `anthropic-ratelimit-requests-limit`. The moment at which request capacity is full again, written as an RFC 3339 time, is in `anthropic-ratelimit-requests-reset`.